Halfway through a project, Fatima's client, an event planner, asks for a change: the headcount message in Zoom chat should now let people pick a meal from a list and submit it. Fatima built the integration to post as the planner, and she can't find a way to add the list.

The Zoom Team Chat API she used doesn't offer one. The Zoom Plugin's API Selection Guide marks these features as supported by the Zoom Chatbot API and not by the Team Chat API: rich cards, buttons, forms, dropdowns, slash commands, webhooks, button click handling and form submissions. For the meal picker, Fatima needs the Chatbot API, which posts as a bot to `https://api.zoom.us/v2/im/chat/messages` using Client Credentials. The guide notes that one application can use both APIs, so her existing user messages can stay.